**An empty `input_required` result doesn't make Claude wait**

`input_required` is the Model Context Protocol (MCP) result type used for elicitation, a server's request for the person's input, on specification version 2026-07-28. One such result and the call that answers it make a round. An `input_required` result with no `inputRequests` and no upload targets isn't a way for a server to wait. Claude calls again at once, and each call uses up a round. In a chat conversation a tool call should keep to nine rounds, and past that the call can fail.